`claude update` is the command that updates Claude Code manually:

```
claude update
```

Claude Code also keeps itself up to date automatically, so that users have the latest features and security fixes. Updating to the latest version is the first step in getting started with the `/security-review` command, which checks a codebase for vulnerabilities. After the update, the developer runs `/security-review` in the project directory.